**Hi! I have maybe three sentences from my manager about a new LinkedIn campaign and not much else. Can LinkedIn Ads Skills by PaidSync.ai turn something that thin into a plan?**

A short brief is the starting point that one of its skills is described as using. In LinkedIn Ads Skills by PaidSync.ai, a plugin in the Claude marketplace, `linkedin-campaign-build` plans a complete LinkedIn campaign from a short brief. The plan includes the campaign group and the objective. It also sets out targeting by job title, function, seniority, company and industry, together with exclusions and the audience size. According to the listing, the plugin's skills ask for your approval before any change.